Managed Agents mirrors the Messages API on every platform that lists preserved thinking for it: the model lists are identical. On the Claude API and on Claude Models on Google Cloud (Anthropic managed), both APIs show nine models. On Claude Platform on AWS, both show seven, without Claude Mythos 5.2 and Claude Mythos 5.1. Preserved thinking determines which thinking blocks from earlier turns Claude can use.